**Q: A command in my sandboxed Claude Code session tried to reach a website and failed immediately, and only later did I see a card asking about it. What's going on, and how do I let it through?**

That is how the sandbox's network prompt works after Claude Code 2.1.349 changed it. A command to a site you haven't allowed now fails at once, and the question comes afterward: a card asks you about the site once the turn is over. Two shortcuts answer it:

- `Ctrl+X O` allows the site for this session.
- `Ctrl+X Y` allows the site always.

After you allow the site, Claude retries.